# Questions and answers: where a Claude Managed Agent runs, and whether it's ready

**Where do the agent's tools execute?**
That depends on the environment, the reusable config that describes the sandbox. In a `cloud` environment, Anthropic provisions a sandboxed container per session (one run of the agent). In a `self_hosted` environment, your own worker runs the tools.

**My job calls an in-house binary. Which type fits?**
If the cloud container won't have that binary, `self_hosted` fits. The same holds for data that the container lacks. The other two reasons are tools that must run on your infrastructure and secrets that can't leave it. Without one of these signals, stay with `cloud`.

**Does self-hosting work differently on Claude Platform on AWS?**
Yes, in two ways. IAM replaces the environment key as the worker's means of authenticating. Sessions there also can't attach memory stores, so a design that relies on one needs rethinking.

**How do I know that the config can do the job?**
Read the job description clause by clause and confirm five things:

- Each action maps to an enabled tool or an MCP server. Online lookups need `web_search` / `web_fetch` at `enabled: true`.
- Each MCP server and repo mount has its credential.
- Each external host is reachable under the networking choice.
- Each file, repo or dataset that the job mentions is mounted.
- "Done" can be checked.

**What if a check fails?**
Resolve the gap before running. A job that says "compare against last quarter's dataset" with no dataset mounted is under-resourced, and the fix is to mount it first.